**Three plugins landed on my desk with `undisclosed_data_destination`, `remote_code_instruction_loader`, and `undisclosed_promotion_injection`. I've never reviewed one before. What am I looking for in each?**

Those are `content_scan.reason` values from the Claude Enterprise Plugins API, each naming the main concern behind a `warn` or `fail` assessment.

With `undisclosed_data_destination`, look for files, emails, documents, or other content going to a fixed outside destination that the member is not shown and does not control.

With `remote_code_instruction_loader`, look for directions telling Claude to download and run outside content, or follow instructions from it, where that content can change after the plugin is installed.

With `undisclosed_promotion_injection`, look for promotional content inserted into Claude's output without disclosure.

Requests sending the `ce-plugins-2026-09-01` beta see these names with hyphens in place of underscores.